### Reference: the `user.custom_tool_result` event

In Claude Managed Agents, `user.custom_tool_result` is the event type that a client sends to hand back what a custom tool produced. A custom tool is one that your own code executes. With the Anthropic Python SDK, the event goes into the `events` list of `client.beta.sessions.events.send`, along with the session's ID:

```python
client.beta.sessions.events.send(
    session_id=session.id,
    events=[
        {
            "type": "user.custom_tool_result",
            "custom_tool_use_id": "sevt_abc123",
            "content": [{"type": "text", "text": "All 42 tests passed."}],
        }
    ],
)
```

Three keys make up the event shown: `type`, `custom_tool_use_id` and `content`.